A root-checking helper such as `is_path_allowed()` belongs in every tool of a Model Context Protocol (MCP) server that accesses files or directories. The helper, written by the server developer, returns true or false depending on whether a path lies within the approved roots, which are the files and folders granted to the server. Timing matters: the tool calls the helper before it performs the actual file operation. The MCP SDK does not make this call automatically.